**I thought a Claude data export contained the full text of my artifacts. Mine just has a list of URLs. What happened?**

Claude data exports are changing to list artifacts as links. The change is rolling out, so until it reaches a given user, their export may still include artifact contents, which explains what you remember. In the new format each artifact gets a link, and the list can also show details such as title, description, type, dates, view counts, and how many people the artifact is shared with. The export leaves out the artifacts' text, files, comments, and earlier versions, as well as any files uploaded to artifacts.